**Seeing what changed on a service account**

To compare a service account's setting before and after an edit, read `previous_value` and `current_value` in the Claude API compliance feed (`GET /v1/compliance/activities`). Beside them, `type` says which field they describe, with the possible values `description`, `organization_role` and `unspecified`. This detail may be missing from a record, because the list that holds these entries is optional. That list is the `updates` array of the `platform_service_account_updated` activity.